**Side-by-side comparison: a chat window and a nightly job, both streaming from Claude**

Two programs written with the Anthropic Python SDK send requests to `claude-opus-5-6` on the Messages API. Both create `client = anthropic.Anthropic()` and both stream, for different reasons.

The chat window has a person watching, so it processes text as it arrives:

```python
with client.messages.stream(
    max_tokens=1024,
    messages=[{"role": "user", "content": "Hello"}],
    model="claude-opus-5-6",
) as stream:
    for text in stream.text_stream:
        print(text, end="", flush=True)
```

The nightly job has no audience and uses the text only at the end:

```python
with client.messages.stream(
    max_tokens=128000,
    messages=[{"role": "user", "content": "Write a detailed analysis..."}],
    model="claude-opus-5-6",
) as stream:
    message = stream.get_final_message()

for block in message.content:
    if block.type == "text":
        print(block.text)
```

| | Chat window | Nightly job |
|---|---|---|
| Reason to stream | Show text early | Large `max_tokens` |
| `max_tokens` | 1024 | 128000 |
| Inside the `with` block | Loop over `stream.text_stream` | Call `stream.get_final_message()` |
| What the code receives | Pieces of text | One complete `Message` |
| Where printing happens | During the stream | After the block closes |

The job cannot simply call `client.messages.create()`, because the SDK requires streaming for large `max_tokens` values to avoid HTTP timeouts. Server-sent events hold the HTTP connection open while the long answer is generated. Since the job ends up with content blocks and not bare strings, it tests `block.type == "text"` before reading `block.text`.